**A teammate put the files beta in our shared API wrapper**

*All our services call Claude through one wrapper. Someone added `self-hosted-files-2026-12-09` as a default so that file calls to our self-hosted Claude Managed Agents server would work. I have a bad feeling about it. Justified?*

Yes. The hosted service refuses `self-hosted-files-2026-12-09`, so the default is wrong for any service whose traffic goes there. That beta should reach your self-hosted server and nothing else.

Remove the default and pass the beta on each SDK call that involves files, instead of setting it once on the client. In Python, listing a session's files on your server looks like this:

```python
betas = ["managed-agents-2026-04-01", "self-hosted-files-2026-12-09"]
client.beta.files.list(scope_id=session_id, betas=betas)
```